"System prompt content not shown" tops the word cloud of popular requests that a developer made for a marketing agency's all-hands. Nobody typed that phrase.

The Compliance API local session messages endpoint (Claude Enterprise only) writes some records itself and tags them with `provenance.type` `synthetic_marker`. One stands in for the system prompt, which is never returned. Another is inserted where the client rewrote or compacted its conversation history mid-session. No model produced them, so `model` is `null`. The system prompt marker can carry `"role": "user"`, and user messages also have a `null` model, so neither field identifies a marker. Check `provenance.type` and exclude markers from the counts.

```json
{
  "role": "user",
  "model": null,
  "provenance": {"type": "synthetic_marker"},
  "content": [
    {"type": "text", "text": "[system prompt content not shown]", "truncated": true}
  ]
}
```